Artifacts that several chats changed can outlive the chat that made them in Claude Desktop on third-party (3P) 20.3155.0 or later. This covers live artifacts (interactive pages), designs, and decks. Automatic deletion removes one with the last chat that changed it, or later if it is still in use; before 20.10192.0, a change from a task or Code session doesn't keep it. When the user deletes the chat, an artifact also changed by another chat, a task, or a Code session stays. If another chat changed it, automatic deletion can still remove it with the last of those chats.